**Help desk reply: "I deleted that Word conversation, so why is it in the export?"**

Hi Priya,

What you saw is normal for the Compliance API, which our Claude Enterprise organization uses to list local sessions (Claude conversations run from products such as the Office add-ins).

Your session shows `product_surface` as `office_agents/word`, meaning Claude for Microsoft 365 in Word. Its siblings are `office_agents/excel`, `office_agents/powerpoint`, and `office_agents/outlook`; the Google add-ins use `office_agents/google_docs`, `office_agents/google_sheets`, and `office_agents/google_slides`. Had it read only `office_agents`, I could not have told you which family it came from, because that value means the app was not recorded and nothing else in the response says.

Deleting in the add-in, whether Microsoft or Google, happens on the client alone. Local session objects have no `deleted_at` and no `status`, so the API has nowhere to show your action. The session stays listed until retention removes it.

How long that takes depends on the organization that ran the session:

- **Default:** 6 years from capture.
- **Finite custom conversation retention period for chats or all data:** that period instead, longer or shorter.
- **HIPAA readiness enabled:** 30 days from capture, or the custom period if shorter; the 6-year default does not apply.

You asked how we would confirm it has expired. Once all its calls age out, `GET /v1/compliance/apps/sessions/local/{session_id}` returns 404, but that status alone proves little. The same 404 is returned when the session does not exist, when it belongs to an organization our key cannot read (including one under another parent organization), and when zero data retention is in effect for it. A malformed ID gives 400. Until expiry, the call returns the plain session object, with no envelope and no transcript.

Sam